**Q: Our AI policy already bans vendors from training on our data. I assume that covers us even if the vendor's terms allow training by default?**

No, at least not as the `/vendor-ai-review` skill treats it. That skill, part of the ai-governance-legal plugin in Anthropic's claude-for-legal repository, lists your situation as one of the common conflicts in its AI policy consistency check: the company's policy prohibits vendor training on its data, while the vendor's terms permit it by default. The skill tells Claude to flag the mismatch, and it places the fix in the contract itself. The agreement needs either an explicit prohibition on training or a confirmation that you have opted out.